`tinyphone-compare` is a skill in the Tinyphone plugin for Claude that compares Tinyphone with other options. According to the marketplace listing, it covers Screen Time and Assistive Access, and the kid phones Gabb, Bark Phone, Pinwheel and Troomi. It also covers Jitterbug for an older parent, along with three dumb phones: Light Phone, Wisephone and Punkt.